**`keepAwakeEnabled`**

`keepAwakeEnabled` is a configuration key in Claude Desktop on third-party (3P) that either allows keep-awake, or blocks it and hides its toggles. Keep-awake matters for scheduled tasks, which run locally and need the device awake with the app open. With **Keep computer awake** turned on under **Settings > Desktop app**, the device doesn't go to sleep when idle while Claude Desktop is open, though closing a laptop's lid still puts it to sleep.